Every federated access token, meaning the short-lived Anthropic token that Workload Identity Federation mints for a workload's JWT, is scoped to a single workspace. It never spans several, even when its federation rule is enabled for more than one. Claude API calls made with the token are subject to that workspace's rate limits, and their usage is attributed to that workspace. In both respects the token behaves the same way an API key does.